Priya has built a small recipe-sharing web app on her weekends, and so far anyone who opens it sees the same screen. She wants visitors to have their own accounts, and she would like to set that up while working in Claude, where she already writes most of her code.

The Clerk plugin in the Claude marketplace is meant for this job. Its listing, at claude.com/marketplace/plugins/clerk, carries the tagline "Add authentication, organizations, and billing" and says that developers can add Clerk authentication to their app directly through Claude. Authentication is the step in which an app confirms who a user is. To get started, Priya opens the listing and selects "Add to Claude", a link that opens in a new tab. The tagline also names organizations and billing, two further areas that the Clerk plugin covers.